**Limits of `input_tagging`**

`input_tagging` lets the Claude apps gateway (Claude Code v2.1.316 or later on the server) tag text for an Amazon Bedrock guardrail, but no value stops a developer who deliberately puts text where no tag goes. Don't count on the guardrail to evaluate untagged content. That includes messages the chosen value leaves out, tool definitions, tool call inputs, images, and PDFs, among others. The system prompt is also untagged unless the value is `all_messages_and_system`.